Before her dashboard can listen to Zoom events, Adaeze, a data engineer at a clinic network, has to obtain a credential from her server and track when it runs out.

Zoom WebSocket connections require a Server-to-Server OAuth access token. The example `ZoomWebSocketClient` in the partner-built Zoom plugin (Anthropic's knowledge-work-plugins repository) obtains one in `getAccessToken()`:

```javascript
const credentials = Buffer.from(
  `${this.config.clientId}:${this.config.clientSecret}`
).toString('base64');

const response = await axios.post(
  'https://zoom.us/oauth/token',
  new URLSearchParams({
    grant_type: 'account_credentials',
    account_id: this.config.accountId
  }),
  {
    headers: {
      'Authorization': `Basic ${credentials}`,
      'Content-Type': 'application/x-www-form-urlencoded'
    }
  }
);

this.accessToken = response.data.access_token;
this.tokenExpiry = Date.now() + (response.data.expires_in * 1000);
```

The client ID and secret travel base64-encoded in a `Basic` Authorization header, while the grant type and account ID go in a form-encoded body. Because `expires_in` is in seconds, it is multiplied by 1000 and added to the current time to give the expiry.